**Q: I just installed the commercial-legal plugin from Anthropic's claude-for-legal repo. What can the renewal-tracker skill actually do?**

It works in four modes, all built around a renewal register, the YAML file where each contract's renewal terms and cancel-by deadline are kept. Mode 1 ingests a renewal that a contract review hands off. Mode 2 reports what is coming up, and it is what you get by default. Mode 3 scans your contract lifecycle management (CLM) system or e-signature tool to populate the register. Mode 4 reports cancellation windows that were missed. Running `/commercial-legal:renewal-tracker` with no arguments gives you Mode 2, and `/commercial-legal:renewal-tracker --missed` gives you Mode 4.